Stop at the first failed call: this is a requirement of Claude's browser use tool, and it applies per turn. When a response holds several browser calls and one returns an error, none of the calls after it may run. Stopping doesn't mean staying silent, because each unrun call still needs its own `tool_result`. A loop written by hand around the beta browser toolset of the Anthropic Python or TypeScript SDK must do both things itself. Each such answer is flagged `is_error`, names the call's `toolset_name`, and reads `Not executed: an earlier action in this turn failed.`